**Q: Is there any way in Claude Enterprise to check uploaded skills for security problems?**

There is a capability for that, called Skill and plugin security scanning. When a Claude Enterprise custom role grants it, members can run a scan on skills and plugins when they're uploaded, to catch possible security concerns. It covers plugins as well as skills.

Scanning is listed separately from Create skills, which is the ability to create or upload custom skills, so look at both when you configure a role at Organization settings > Roles. As with other capabilities, the feature must be enabled at the organization level before a custom role can grant it, and the member's role must be set to "Custom."